Three different data jobs map to three companies in the Data and analytics category of "Powered by Claude", Anthropic's curated list of businesses that use Claude. Moving data between applications and systems so that they interoperate is the purpose of the enterprise integration platform from Interop.io. Letting anyone analyze data and produce visualizations is the aim of the AI Data Analyst named Julius AI. The whole data lifecycle, starting at ingestion and processing and ending with building and sharing data and AI applications, is covered by Snowflake.